**`reprice_unavailable` and `not_enabled` in the outcome object**

`reprice_unavailable` and `not_enabled` say that a Claude retry was served with no fallback credit and that nothing in the request needs changing. They can show up under `strict` as well as `best_effort`, the two redemption modes. Both are `reason` values of `usage.fallback_credit`, the outcome object that comes with the `fallback-credit-2026-07-01` beta. The object describes the response that contains it and no other. A streamed response sends it two times, first in `message_start` and then in the final `message_delta`.